**Is there a Claude plugin for keeping an eye on my site's Google rankings?**

Yes, one such plugin is Google Search Console by Markifact, which appears in the Claude marketplace. Markifact is the developer, and the plugin's stated purpose is to track rankings, clicks and indexing in Claude. If you are browsing the marketplace by category, look under Marketing, APIs or Websites, since those are the three categories that the plugin is listed in. The listing's opening line puts it this way: "Track rankings, clicks and indexing in Claude."